A deny rule that names the whole `Bash` or `WebFetch` tool also applies to Cowork's `mcp__workspace__bash` and `mcp__workspace__web_fetch` tools in the Claude Desktop app. A managed `Bash` deny rule therefore stops Claude from running shell commands in Cowork, and Claude Code reports the block under the Cowork tool's name: `Permission to use mcp__workspace__bash has been denied.` Allow rules work differently, since Claude Code never applies a `Bash` allow rule to `mcp__workspace__bash`.

```json
{
  "permissions": {
    "deny": ["Bash"]
  }
}
```